`stream=True` on the Claude API Python tool runner

In Anthropic's Python SDK, `client.beta.messages.tool_runner(...)` is the beta helper that runs the loop of model turns and tool calls. Passing `stream=True` changes what each iteration yields: a stream for one turn, which the caller consumes event by event. Calling `get_final_message()` on that stream returns the accumulated message for the same turn.

```python
runner = client.beta.messages.tool_runner(..., stream=True)  # ... = your other arguments

for stream in runner:
    for event in stream:
        print(event.type)
    message = stream.get_final_message()
```